Every request from a veterinary clinic's booking bot includes a setting that obliges the model to call the calendar-lookup function rather than decide for itself whether to. The developer added it long ago so the bot would never guess at open slots. After the model ID changes to `claude-opus-5-6`, those requests come back as 400 errors.

That setting is called forced tool use, and it is one of the request settings that can return a 400 error on Claude Opus 5.6. Prefill and sampling parameters are two other examples.

The "Request requirements" part of the Claude Opus 5.6 migration guide covers these settings: https://platform.claude.com/docs/en/models/opus-5-6/migration-guide#request-requirements. The developer can also have Claude survey the project without changing any files:

```text
/claude-api list what breaks moving to claude-opus-5-6. Don’t edit code.
```